**What does "target" mean for a Claude Tag Bundle, and if I print them all in Python, is that everything Claude can reach?**

A Bundle is a named set of access such as connectors and repositories, and its targets are its attachments to Slack channels and workspaces. List them by sending the Bundle's `capp_` ID:

```python
client = anthropic.Anthropic()

targets = client.beta.organization.claude_tag.bundles.targets.list(
    "capp_011CZkZjLP1cWxj5EtMmdgbq"
)

for target in targets:
    print(f"{target.id}: {target.type}")
```

The loop fetches more pages automatically as needed. The output isn't everything, because targets don't show all of Claude's access. Check claude.ai for Bundles attached to anything else, such as your Slack defaults or a rule that covers many channels. The Claude Tag API is a beta for Claude Enterprise organizations only.